Before a team can ask Claude to search its Informatica enterprise catalog for tables, columns or policies, two things have to be in place. One is a tenant on Informatica Intelligent Data Management Cloud, abbreviated IDMC. The other is the Informatica Catalog Discovery connector. These are the stated requirements of Informatica, the catalog discovery plugin in the Claude marketplace, and both apply rather than one or the other.